The regulatory-legal plugin's cold-start-interview skill (anthropics/claude-for-legal) gives users without regular attorney access advice on finding a lawyer. It calls the professional regulator's referral service the fastest starting point: the state bar in the US, the SRA/Bar Standards Board in England & Wales, the Law Society in Scotland, Northern Ireland, Ireland, Canada and Australia, or the local equivalent. Many offer free or low-cost initial consultations, it says. Small businesses are pointed to local law school clinics and, in the US, SCORE mentors, and individuals to legal aid organizations.